**Troubleshooting: Claude Code doesn't use the Amazon Bedrock connection from the Enterprise Admin Console**

These cases concern developers who signed in to the organization from Claude Code. A base URL is the address in **Bedrock base URL**, or in the matching field for another cloud provider, on the **Connection** page. When it's filled in, Claude Code sends model requests there, as Claude Desktop does.

**Claude Code doesn't start, or requests go to a different provider.** Check the version. Before 2.1.336, Claude Code uses whichever provider is set on the computer in place of your base URL, and it doesn't start when the computer sets none.

**The address redirects.** Claude Code won't follow a redirect that sends a model request to another server. Replace the base URL with the final address.

**Developers ask about an approval prompt.** The prompt is expected. Each developer approves the address before an interactive terminal session uses it. The approval matters because the operator of that address receives the prompts and whatever signs each request: a token from your **Helper script** or identity provider, a Google Cloud or Azure token, or an AWS signature and session token. That credential can come from the developer's own cloud sign-in.

**Only some computers are affected.** Inspect their Claude Code managed settings. A cloud credential or custom request headers there can keep Claude Code off your connection.

**AWS GovCloud with no Bedrock base URL.** The terminal has to reach the FIPS endpoints that Claude Desktop also uses, `bedrock-runtime-fips.<region>.amazonaws.com` and `bedrock-fips.<region>.amazonaws.com`. Versions earlier than 2.1.336 call `bedrock-runtime.<region>.amazonaws.com` and `bedrock.<region>.amazonaws.com`, so keep both pairs allowed until everyone has updated.